An office manager at an architecture firm is trying to tie the company's Slack workspace to its Claude organization. She types `@Claude connect`, expecting a code, and instead reads: "This workspace's Claude app installation is out of date — it hasn't granted the [permission name] permission(s)", with the actual permission filled in.

This Claude Tag reply means the Claude Slack app was never granted a permission that Claude now needs, because that permission wasn't part of the app when the workspace approved it. Claude can't create the link code, also called the pairing code, until the updated permission set is approved. A Slack admin has to reinstall the Claude app or approve its updated permissions first. After that, the command can be sent again to get the code.